**Guidance that applies to one folder**

Mei works in a monorepo with Python services and a TypeScript frontend. Her Python guidelines load in every Claude Code session, even when she spends the day on frontend components.

Files in `.claude/rules/` fit this case. Rules load every session or when matching files are opened, can be scoped to file paths, and work best for language-specific or directory-specific guidelines. A rule with `paths` frontmatter loads only when Claude works with matching files, which saves context and keeps CLAUDE.md focused.

The neighboring features have other scopes. CLAUDE.md covers the whole project and loads every session. Skills are task-specific and load when invoked or relevant.

Mei moves the Python guidelines into a file under `.claude/rules/` and adds `paths` frontmatter matching her Python services. Build commands and architecture notes remain in CLAUDE.md.